A research assistant for a gardening magazine appends everything it learns to one ever-growing notes file, covering soil, pests, roses and house style together. The developer wonders how long that design can last once the file holds months of findings.

In a Claude Managed Agents memory store (public beta), which keeps text documents across sessions, that file is a single memory. A memory has a `mem_...` ID, is one text file addressed by `path`, and is limited to 100KB. Many small files are preferable to a few large ones, so the notes should be split by subject, each at its own path. This Python call creates one such memory in an existing `store`:

```python
client.beta.memory_stores.memories.create(
    store.id,
    path="/roses.md",
    content="Articles on roses list pruning months.",
)
```